**Plan-validate-execute in Agent Skills**

Plan-validate-execute is an Agent Skills instruction pattern intended for batch operations and destructive operations. It splits the job into three ordered phases. The agent first creates an intermediate plan in a structured format. It then validates that plan against a source of truth, the authoritative data the plan must agree with. Execution comes last and happens only after the plan has been validated.